A fellowship applicant has drafted an idea and wonders when to show it to her advisor: now, or after every plan is written? The Skill 9 Meta-Framework, which coordinates the eight steps of the scientific-problem-selection skill in Anthropic's bio-research plugin, places that conversation in the middle of the first month.

Its plan for the month has four steps. She works through Skills 1-4, called the foundation, which produce the ideation document, risk assessment matrix, impact assessment and parameter strategy. She then shares the result with a mentor for an alignment check. If major changes are needed, she iterates; the framework expects looping back and treats it as good. After that she completes Skills 5-8, called execution planning, which yield the decision tree map, adversity playbook, problem inversion analysis (if needed), and the integrated project plan with communication materials.